**Briefing: mitochondrial content in single-cell RNA-seq QC**

*Subject.* This briefing covers how the scverse QC guidelines treat mitochondrial percentage (MT%), the portion of a cell's counts that come from mitochondrial genes. The guidelines ship with the single-cell-rna-qc skill in the bio-research plugin of Anthropic's knowledge-work-plugins repository.

*Meaning.* Elevated MT% indicates cells that are stressed, apoptotic or lysed. Values under 5% are typical for most tissues, and metabolically active cells can reach 10-15%. Context matters, since cardiomyocytes and neurons naturally carry more mitochondrial content.

*Identification.* Human mitochondrial genes such as MT-ND1 and MT-CO1 carry the prefix 'MT-', while mouse genes such as mt-Nd1 and mt-Co1 carry 'mt-'.

*Filtering.* Two filters work together. The first uses 3 Median Absolute Deviations (MADs) from the median, calculated on raw percentages with no log transformation. It is deliberately more stringent than the count filters because high MT% is a strong sign of dying cells. The second is a hard limit of 8%, described as a conservative cutoff that works across most tissues. For metabolically active cell types it should be moved up to 10-15%.

*Plots.* MT% appears in three scatter plots. In counts vs genes, where it supplies the color, high-MT% cells often cluster at low counts and genes. That plot should show a strong positive trend (R² > 0.8 is typical), and points that stray from it may be outliers. Counts vs MT% should slope negatively, because dying cells have fewer counts; vertical stratification there may indicate batch effects, and cells combining high counts with high MT% are suspicious. Genes vs MT% looks similar but is often more weakly correlated, and it is useful for spotting gene detection issues.